**Turning descriptions and images into a working page**

Someone who has a written idea for a site and a few images of the look they want can get a functioning web interface from those materials. For a portfolio, the result can carry both the story of a career and a chosen aesthetic, provided a resume and past projects come along with the request. What makes this possible in Claude is the pairing of two abilities, vision and coding, applied together to the same task.